**Q: I spend most of my week reading material that companies publish themselves. Does the Aiera plugin for Claude have anything for that, and what are the tools called?**

It does. Company publications are one of the kinds of data named in the Claude marketplace description of the Aiera plugin, which gives access to Aiera's financial data APIs. Four tools deal with company documents:

- `find_company_docs`
- `get_company_doc`
- `get_company_doc_categories`
- `get_company_doc_keywords`

Filings are handled by a different pair of tools in the same plugin, `find_filings` and `get_filing`.